A genealogy app bundles dozens of transcribed family letters into one prompt. To judge whether a bundle is too big, its Rust code divides the character count by four, and the developer doesn't trust the result.

The Claude API can count tokens, and the Anthropic Rust SDK (the beta `anthropic` crate) does it from the request that is already built. `MessageCountTokensParams::from` converts a reference to the message params, so no second copy of the prompt has to be assembled by hand:

```rust
let params = MessageCreateParams::new(
    "claude-opus-5-6",
    [MessageParam::user("Summarize these letters: ...")],
    16000,
);
let count = client
    .messages()
    .count_tokens(MessageCountTokensParams::from(&params))
    .await?;
```

`client` is an `anthropic::Client`. The conversion only borrows `params`, which therefore remains available for `client.messages().create(&params)` once the app decides that the bundle can be sent.